A developer at an online furniture shop builds a returns agent that asks a staff member to sign off on each refund. She assumes that asking the question freezes the agent until somebody replies, the way a form waits for a click.

That assumption fails in Claude Managed Agents (beta, header `managed-agents-2026-04-01`) when the session uses async tools. With async tools, the agent calls its tools from scripts, and it keeps working while one call waits on a person. If the pending question is the only thing standing between the agent and the refund, the money can go out before anyone answers.

She needs something that holds the refund itself back. She can set the `always_ask` permission policy on the tool that issues the refund, or check for the approval in her own code that sends the money.